**Briefing: Reported Results from Yoodli's Claude-Based Roleplays**

**Subject.** Yoodli, a software startup that builds on the Claude Platform, offers AI roleplays in which people rehearse high-stakes conversations with simulated personas. The figures below are those reported in Anthropic's Yoodli case study.

**Across customer organizations.** Sales reps who practice three or more roleplay scenarios per week close 23% more deals. New sales hires ramp 40% faster.

**Snowflake.** This Yoodli customer recovered more than 1,600 manager hours per quarter. Managers had previously spent that time running manual, repetitive roleplay sessions. Participation reached 94% across more than 3,000 sales reps.

**Google Cloud.** The company used Yoodli to certify over 15,000 partner reps globally. The case study says that a program of this scale would have been extremely difficult with traditional coaching alone.

**Use outside enterprise sales.** Individuals also use the platform to practice everyday communication. Yoodli CTO Derek Sessions said that users recovering from strokes, users with workplace anxiety and users who struggle with stammers have all reached out to share how Yoodli helped them achieve their goals. "For these users, the fact that it's a private, safe space with endless practice has been key," he said. Professionals in healthcare and education settings use roleplays as well, to prepare for emotionally complex conversations in which clarity and empathy are critical.

**Reading the numbers.** The 23% figure applies to reps at the stated practice frequency of three or more scenarios weekly. The hours and participation figures belong to Snowflake alone, and the certification count belongs to Google Cloud alone.